**If I append both a style guide file and an inline instruction to Claude Code's system prompt, which lands first? I assumed it follows the order I type the flags.**

Flag order makes no difference: the file's contents come first. Take this command, which needs Claude Code v2.1.283 or later because it uses an append flag together with its file form:

```bash
claude -p --append-system-prompt-file ./style.md --append-system-prompt "Always reply in French" "Summarize README.md"
```

Claude receives the default system prompt, then the contents of `style.md`, a blank line, and finally `Always reply in French`. Moving `--append-system-prompt` ahead of `--append-system-prompt-file` produces the same sequence.